**`queued_turn_count` missing from a result. Why?**

*TypeScript Agent SDK, recent version. The last result had no `queued_turn_count` and its totals were zero.*

That pattern fits the final result Claude Code emits after a crash or a fatal startup error. That result omits `queued_turn_count`, and it may carry zeroed totals.

Normally the field, which is part of `SDKResultMessage` in Agent SDK v0.3.242 or later, reports how many messages sent with `origin: { kind: "human" }` were still waiting in the command queue when the result was produced. An absent field means something different from `0`, so avoid defaulting one to the other in your code. A `0` says that no such messages were waiting, although a turn can still follow. An absent field gives you no count at all.